**Smaller requests are not cached requests**

Uploading less data per turn and reading a prompt from the cache are two separate benefits on the Claude API. The first comes from storing the conversation on the server and sending only what is new. The second still depends on cache breakpoints that you place yourself, exactly as you would when resending the full history. The feature that shrinks requests is message threads, a beta enabled with the `message-threads-2026-08-12` header, and it leaves every prompt caching decision to you.